# How to prepare to contribute to Claude for Legal

Contributors to Claude for Legal, a project owned and managed by Anthropic, PBC, make several representations when they sign its Contributor License Agreement (CLA). These steps follow the terms of the Individual Contributor License Agreement v2.2.

1. **Read the agreement.** It is the file CLA.md in the GitHub repository anthropics/claude-for-legal, where "the Company" means Anthropic, PBC.

2. **Check that you can grant the license.** Under section 4 (Legal Entitlement), you represent that you are legally entitled to do so. If an employer has rights to intellectual property you create that includes your Contributions, you represent one of three things: you have permission to contribute on the employer's behalf, the employer has waived those rights for your Contributions to Anthropic, or the employer has executed a separate Corporate CLA with Anthropic.

3. **Confirm authorship.** Section 5 (Original Creation) has you represent that each Contribution is your original creation. Section 7 covers submissions on behalf of others.

4. **Disclose known restrictions.** You also represent that your submissions give complete details of any third-party license or other restriction, including related patents and trademarks, that you are personally aware of and that is associated with any part of your Contributions.

5. **Sign.** Anthropic must have a signed CLA on file from each Contributor to clarify the intellectual property license granted with Contributions. The agreement describes itself as protecting you as well as Anthropic and its users.

6. **Mark what you are not contributing.** "Submitted" covers electronic, verbal, or written communication to Anthropic or its representatives, including on the mailing lists, source code control systems, and issue trackers managed by or for Anthropic to discuss and improve its products. Communication that you conspicuously mark or otherwise designate in writing as "Not a Contribution" is excluded.